**The `mode` parameter in Claude Code managed settings configuration**

`mode` is an optional body parameter of Update Claude Code Managed Settings Configuration (`POST /v1/organizations/claude_code/managed_settings/configuration`), a beta Claude API endpoint for Claude Enterprise organizations. It sets the organization's new Claude Code managed settings mode. The value is an object with a `type` field, and two forms exist: `{"type": "organization"}` and `{"type": "rbac_groups"}`. This request body selects the second form:

```json
{"mode": {"type": "rbac_groups"}}
```